**Q: My system prompt says "only ship the order if the fraud check comes back clean." That's a real control, right?**

It's an instruction that depends on how the agent reads a result, and you shouldn't rely on that reading to hold back a risky step. This applies to Claude Managed Agents sessions with async tools, the beta feature where the agent calls tools from scripts.

Tool output can include text from outside your control, such as an email, a ticket, or a fetched page, so treat it as untrusted. An attacker who shapes that text might try to redirect the agent, and while the fraud check is still open the agent might take the text for its result. Guard the shipping action itself: set `always_ask` on that tool, or do the check in your code that ships.